A video-editing agent runs on a big monitor, and the developer halves each screen capture before sending it. Clicks now land up and to the left of their targets. He also offsets positions after every close-up view, which makes things worse.

In Claude's computer use toolset, `computer_toolset_20260801`, all positions use one frame: the pixel space of the full-display screenshots that the application returns, with the origin at the top left. That covers every `coordinate`, `start_coordinate`, and `region` value, and the position that `cursor_position` reports.

Both bugs follow from this rule. An application that scales screenshots down must scale coordinates back up before applying them to the real display, so with half-size captures `[500, 300]` becomes `[1000, 600]`. After a `zoom`, which returns a close-up of one region, coordinates remain in the full screenshot's space and are never relative to the zoomed image, so no offset is needed.